**Checking session creation code for an old model ID**

Updating the agent definition isn't the whole migration when the application names a model while creating sessions, for example through Python's `client.beta.sessions.create()`. Claude Managed Agents, a beta feature, calls this overriding the model, and the override is one of the places where an old model persists. Both the new model ID and the settings chosen for that model have to be written into the session override as well.